A staffing agency writes its own explanatory notes to recruiters whenever their appeal for extra Claude usage is accepted or refused. Its Python developer wants both outcomes in one module, with only the agency's note reaching the recruiter.

The Spend Limits API, offered to Claude Enterprise organizations only, resolves these spend limit increase requests. In the Python SDK, both methods live under `client.beta.organization.spend_limits.increase_requests` and need an Enterprise Admin API key with `write:spend_limits`. Anthropic emails the member by default after either decision, and `suppress_notification=True` turns that email off.

```python
import anthropic

client = anthropic.Anthropic()
increase_requests = client.beta.organization.spend_limits.increase_requests

def resolve(request_id, accept):
    if accept:
        result = increase_requests.approve(
            request_id, amount="75000", suppress_notification=True
        )
    else:
        result = increase_requests.deny(request_id, suppress_notification=True)
    print(result.id, result.status)

resolve("slir_01AbCdEfGhIjKlMnOpQrSt", accept=True)
```

Each method returns an object whose `id` and `status` the module can log.